A legal technologist reviewing the corporate-legal plugin in Anthropic's anthropics/claude-for-legal repository asks how text copied from a contract is kept from running as a spreadsheet calculation, and which cells need that treatment. The tabular-review skill's Excel Output Spec gives the formula injection defense: prefix the cell text with a single quote.

```
'=SUM(A1:A10)
```

Written this way, the cell displays `=SUM(A1:A10)` as text and does not execute it. The rule applies to every cell containing text sourced from a document, a tool result or a user paste. Two kinds of content are treated as safe: column headers that Claude controls and computed values that Claude produces. A contract quote therefore falls under the rule, while a count that Claude calculated does not.